**Which headers does Create Skill understand?**

*I'm writing a thin HTTP wrapper around the Claude API's Skill upload call. Beyond authentication and content type, which Anthropic-specific headers should it let callers pass?*

Three are listed for the beta Create Skill endpoint, `POST /v1/skills`, and each one is marked optional:

- `anthropic-version` takes a string, such as `2026-10-21`.
- `anthropic-beta` takes an array of AnthropicBeta values.
- `anthropic-workspace-id` takes a string.

Your wrapper should therefore model `anthropic-beta` as a list and the other two as plain strings. For a case where `anthropic-workspace-id` shows up in practice, the curl request for Claude Platform on AWS sends `anthropic-workspace-id: $ANTHROPIC_AWS_WORKSPACE_ID`.